**An unexpected "create" in a plan after changing Claude organizations**

A plan that wants to create something you know already exists deserves a careful read if the Anthropic Terraform provider was just pointed at a different organization. Going ahead with the apply leaves the original resource outside Terraform. The provider doesn't always let things get this far, because after a switch it can also stop with an error. The text of that error is `Resource belongs to another organization`.